During setup for a genomics analysis, a veterinary researcher gets a permission-denied error from the container software on her Linux machine. The nextflow-development skill in Anthropic's Bio-Research plugin (knowledge-work-plugins repository) lists fixes for Docker problems found by its environment check, which must pass before nf-core pipelines run. For her error, the fix is to run this command and then log in again:

```bash
sudo usermod -aG docker $USER
```

The re-login is part of the fix. The skill covers two other Docker failures as well. If Docker is not installed, it should be installed from https://docs.docker.com/get-docker/. If Docker is installed but its daemon is not running, the fix is:

```bash
sudo systemctl start docker
```

The skill tells Claude not to proceed until all environment checks pass, so her Docker issue has to be resolved before a pipeline is selected.